Structured outputs, the Claude Platform feature that makes responses follow a schema, have qualified eligibility for zero data retention (ZDR). Restrictions apply to Covered Models. Prompts and Claude's outputs are not stored. The JSON schema alone is cached, for up to 24 hours since its last use. The same terms cover strict tool use (`strict: true` on tools), which uses the same grammar pipeline.